**Lab exercise: predict what the create call returns**

In this exercise on Claude Managed Agents (beta), read the Python SDK call and answer each question before checking the solution. `client` is an already configured SDK client.

```python
agent = client.beta.agents.create(
    name="Coding Assistant",
    model="claude-opus-5-6",
    system="You are a helpful coding agent.",
    tools=[
        {"type": "agent_toolset_20260401"},
    ],
)
```

**Question 1. `model` was sent as a string. What shape comes back?**
An object. The response repeats the configuration and supplies defaults for `model` fields that were left out. An example response for `claude-opus-5-6` contains:

```json
"model": {
  "id": "claude-opus-5-6",
  "effort": { "type": "medium" },
  "speed": "standard"
}
```

**Question 2. How could the call have set those values itself?**
By passing `model` in its object form, such as `{"id": "claude-opus-5-6", "speed": "standard", "effort": "high", "inference_geo": "global"}`. The field takes either a plain ID string or an object.

**Question 3. Which fields does the response add to identify and track the agent?**
It adds `id` (for example `agent_01HqR2k7vXbZ9mNpL3wYcT8f`), `type` with the value `"agent"`, `version`, and the timestamps `created_at`, `updated_at` and `archived_at`.

**Question 4. What is `version`, and when will it move?**
It is 1 on creation. It goes up each time an update changes the agent.

**Question 5. No permission policy was configured. Which one applies to the toolset?**
The toolset's `default_config` shows `"permission_policy": { "type": "always_allow" }`. That default governs `agent_toolset_20260401`, the pre-built tools for writing code, reading files, searching the web and more, unless you configure a policy. The same agent can be created with curl or the `ant` CLI.